"Zero Trust for AI agents," published by Anthropic, identifies two gaps in conventional security when it is applied to AI agents. Traditional access controls, the guide says, won't prevent agents from misusing legitimate permissions. It also says that monitoring needs to account for attacks designed to succeed through persistence rather than exploitation. The guide raises both points after noting that agents act with autonomy.